Tomasz runs a small bike shop. He typed a long description of a supplier problem to Claude, and now his hands are covered in grease. His workaround has been to open a fresh chat and explain everything again out loud.

Starting over is unnecessary. Claude lets him move between text and voice mode, its spoken conversation feature, inside one conversation, and the earlier context carries over so nothing is lost. On his phone, Tomasz taps the sound wave symbol in the text input field and keeps going hands-free. The switch works in the other direction too. When he needs to give Claude something exact, such as the URL of the supplier's catalog or a snippet of code, he can go back to typing mid-conversation and then resume speaking.